A growth analyst at a software company already pays for a keyword-tracking service and a product analytics platform, and she asks whether a search review can draw on that data directly. The keyword research step of the `/seo-audit` skill, part of Anthropic's Marketing plugin in anthropics/knowledge-work-plugins, uses both kinds of tool when they are connected. With SEO tools connected, it pulls keyword data, search volume, keyword difficulty scores and ranking positions automatically, and it identifies the keywords the site currently ranks for and where it is gaining or losing ground. With product analytics connected, it cross-references keyword targets with actual organic traffic data to validate which keywords are driving visits and conversions. For her, that means a keyword with a good ranking can be checked against whether it brings real visitors who convert.